A freelance web developer opens an interactive Claude Code session and sees a line she didn't expect under the startup banner:

```text
⚠ Allow rule Bash(git -C * status *) allows any option at its * · use an exact value
```

She has several settings files and can't remember where she wrote it. The row is the short form of the warning for a `Bash` allow rule with a wildcard before the rest of the command, where the `*` also matches any inserted options. In an interactive session from v2.1.305 on, Claude Code shows this row and sends the full warning to the debug log. To find where the rule is defined, she runs `/permissions` in the session and selects the rule. She can then rewrite it there as `Bash(git status *)`.